Nadia, a data analyst, starts her test run and it fails before a single question is attempted, because the script cannot reach her tool server.

She is using `evaluation.py` from the mcp-builder skill in Anthropic's anthropics/skills repository. For connection errors, the skill's evaluation guide gives advice that depends on the transport, the way the script talks to the MCP server.

With STDIO, where the script launches the server itself, she should verify that the command and arguments are correct. Those are the values she passed to `-c` and `-a`. With SSE or HTTP, where the server is started separately, she should check that the URL given to `-u` is accessible and that the headers given to `-H` are correct.

The guide also says to ensure that any required API keys are set in environment variables or headers.